**Scores per player always arrive as `{}`**

*Python SDK, Pydantic model, Claude structured outputs. One field is a `dict` of player name to score. No exceptions, no 400, just an empty object every time. What am I missing?*

A `dict` names no keys, so the Python SDK sends that field as an object with empty `properties`. The API accepts an object whose `properties` are empty or missing, which is why nothing fails. Objects must also have `additionalProperties` set to `false`, though, so with zero listed keys the only value Claude can return is `{}`. A `z.record()` field in the TypeScript SDK falls into the same trap. Since player names vary between games, model the field as an array in which each item has a `key` (the name) and a `value` (the score).